Bundle creation needs a check before any retry in the Claude Tag API (beta, Claude Enterprise organizations only). Sending the create request twice produces two Bundles, and no endpoint takes an `Idempotency-Key` to prevent that. When the request times out or returns a `5xx` error, wait briefly, list your Bundles, and look for the new one before you resend. Every other change in the API is safe to repeat.